**GitLab access token types for organization plugin sync**

The GitLab access token is what claude.ai organization sync reads a GitLab-hosted plugin marketplace with. Create it in GitLab first, then add the GitLab configuration (public beta) that holds it. Personal, group, and project access tokens all work, on one condition: the token must be able to read the marketplace project and any plugin source projects located on the same host.